**Q: I'm fairly new to this. I'd like to run Codacy's static analysis locally on just a couple of files I changed. Can the Codacy plugin for Claude Code do that, and do I have to set up the tooling by hand first?**

The skill you want is codacy-analysis-cli, one of the skills in the Codacy plugin for Claude Code. According to its marketplace listing, it uses the Codacy Analysis CLI, a command-line tool, to run local static analysis on whole repositories or on specific files, so a couple of files is a supported case. As for setup, the listing says the skill handles installation, initialization and dependency management. It also handles dry-runs and analysis with JSON output.